**Grep shows forty hits for `output_format` in our repo. Quick rule for sorting them for `anthropic` 1.x (Python)?**

Look at the value. A class name stays as it is, and a dict literal has to be migrated.

```python
# class name: keep
client.beta.messages.parse(..., output_format=Order)

# dict literal: migrate to output_config
client.beta.messages.create(..., output_config={"format": {"type": "json_schema", "schema": Order.model_json_schema()}})
```

Passing a type, meaning a Pydantic model or class such as `Order`, still works on the `parse()`, `stream()` and `tool_runner()` helpers and on the non-beta `messages.count_tokens()`. It is the only `output_format` form that these helpers take in 1.x. Anything shaped like `{"type": "json_schema", ...}` moves to `output_config={"format": {...}}`. Note that `beta.messages.count_tokens()` has no `output_format` parameter in 1.x.